**Claude Opus 5.5 deliberates longer than my simple tagging job needs. I tried capping its thinking tokens in C#, then tried turning thinking off, and got a 400 both times. What's left?**

Set `OutputConfig.Effort`. In the Anthropic C# SDK, that is the control for thinking depth on Claude Opus 5.5, and equally on Claude Opus 5.6 and Claude Sonnet 5.6. It works in both directions, for shallower or deeper thinking, and its default on these three models is `medium`.

Both of your errors are expected. Thinking is always on for these models, so a thinking budget (`ThinkingConfigEnabled` with `BudgetTokens`) returns a 400, and `ThinkingConfigDisabled` returns a 400 at every effort level. Leave `Thinking` unset or send `ThinkingConfigAdaptive`, which is equivalent, and adjust effort instead.